**Interview question with a model answer: one summarizer, two clouds**

*Question.* A summarization service uses Claude Opus 5.6 on the first-party Claude API. It turns on automatic prompt caching by placing `cache_control` at the top level of each request. You are asked to offer the service on Amazon Bedrock and on Microsoft Foundry as well. What do you check first?

*Strong answer.* I would begin with the Bedrock endpoint. Claude Opus 5.6 is available there on `bedrock-runtime` only, and so is Claude Sonnet 5.6, unless Anthropic's docs add Mantle for them. The page for that endpoint tells me which features I lose.

Caching comes next. Automatic prompt caching counts as GA on Bedrock overall, but `bedrock-runtime` answers a top-level `cache_control` field with a 400. The Bedrock build has to switch to explicit cache breakpoints. Changing to Claude Fable 5.2 or Claude Mythos 5.2 would not avoid the work, because Bedrock serves those two models on that same endpoint and nowhere else.

For Foundry I would look at the hosting option. Claude Opus 5.6 runs there only as Hosted on Anthropic, so the deployment request must name that option.

*Weak answer.* "Automatic caching is GA on both platforms, so the code ships unchanged." The candidate has the platform-level status right but has missed the endpoint exception, and the Bedrock requests would fail with a 400.

*Follow-up.* Ask whether a Hosted on Azure deployment could serve this workload. With Claude Opus 5.6 it could not.